**The Sonos Plugin for Claude: An Overview**

The Claude marketplace carries a listing named Sonos, at claude.com/marketplace/plugins/sonos-mcp, under the tagline "Control your Sonos system." According to the listing, the plugin lets a person operate a Sonos system directly from Claude, so that the request and the control both happen "without leaving the conversation."

One group of its abilities concerns what plays. The listing says the plugin can start music and radio from the music services that the user has connected. It can also play the user's Sonos favorites and Sonos playlists, which the listing names separately from those connected services.

A second group concerns where the audio plays. Rooms can be grouped for synchronized multi-room listening and later ungrouped, and music can be moved from one room to another. The plugin's tools, meaning the named operations that it makes available in Claude, include three for this purpose: `add_players_to_group`, `remove_players_from_group` and `move_audio_to_players`. The description speaks of rooms and speakers, while the tool names use the word "players."

Seeing the current state of the system is a third ability. The Sonos listing says that users can see what's playing anywhere in their home, and the tool list contains `get_now_playing` along with `get_households_and_groups_and_players`. The latter name mentions three units of a Sonos setup: households, groups and players.